While prototyping a quest-dialogue generator for a role-playing game, a developer keeps rewriting the uploaded folder of lore rules. After every upload she copies a new identifier into a config file by hand, and she once tried inventing her own label, `v7`.

Her folder is a custom Agent Skill on the Claude API. Updating its files means creating a new version, and version IDs are generated automatically in the form `skver_01AbCdEfGhIjKlMnOpQrStUv`. The copying step disappears once requests set `"version": "latest"`, which always uses the most recent version. The Messages API `container` value in Python:

```python
container = {
    "skills": [
        {
            "type": "custom",
            "skill_id": "skill_01AbCdEfGhIjKlMnOpQrStUv",
            "version": "latest",
        }
    ]
}
```

This setting suits development. In production she should pin a `skver_` ID, because with `"latest"` a version uploaded by anyone in the workspace immediately changes what runs. Either way, the request includes the code execution tool.